`session.streamResponse(to:)` produces cumulative snapshots. When a `LanguageModelSession` is backed by Claude for Foundation Models, the Swift package in beta for iOS 27, macOS 27, visionOS 27 and watchOS 27, each element contains the entire response so far, available as `partial.content`. An element is not a delta, that is, not merely the newly added piece. Iterate with `for try await`:

```swift
let stream = session.streamResponse(to: "Summarize today's top science stories.")
for try await partial in stream {
  print(partial.content)
}
```